**One `create()` per product, or one for all?**

*I'm generating descriptions for a catalog with the Claude PHP SDK. My plan was to loop over products and call the Message Batches `create()` each time. Is that how batches are meant to work?*

A single call can carry the whole set. `$client->messages->batches->create()` takes a named `requests:` argument, a list in which every element is one message request with its own `customID` and `params`:

```php
$batch = $client->messages->batches->create(requests: [
    ['customID' => 'req-1', 'params' => [...]],
    ['customID' => 'req-2', 'params' => [...]],
]);
```

Use your loop to build that list, then submit it once. The returned `$batch` has an `id`, which you pass to `retrieve()` while polling and to `resultsStream()` when reading results. Each `[...]` above stands for a request's parameters, such as `model`, `maxTokens` and `messages`.